To put paid advertising spend next to the sales that the ads claim to produce, a weekly comparison is needed: the last 7 days against the 7 days before. Per-campaign spend, impressions, clicks, results and cost per result for those windows are retrieved with `report_integrated_get` on the native TikTok Ads connector. Claude is directed to make this pull by growth-pulse, the skill in Anthropic's Small Business plugin that reports on whether a business's growth is working.